**Skill description listing cap in Claude Code**

The skill description listing cap limits how many characters of a skill's description Claude Code includes in its listing. Version 2.1.105 (April 13, 2026) raised the cap from 250 to 1,536 characters. That release also added a warning at startup that appeared when skill descriptions were truncated.